Pressed for time, a night-shift foreman with 30 machines on his plan wants to type "looks good" once and be finished. The floor-view setup in the Claude for Manufacturing daily-production-report skill asks for a yes per match or per zone. *"Yes to Cell 1 as shown"* covers the rows shown in Cell 1 and nothing else, and a blanket "looks good" confirms only rows he actually saw. Where a label could match two assets, such as `Puma 3` against `DOOSAN-PUMA-03` and `DOOSAN-PUMA-07`, Claude proposes none and asks which. With more than about 12 machines, the setup goes a zone at a time: show a zone, take its yes, save, move on. Zones he leaves unanswered stay `proposed` and draw no figures.